Planning a move with her roommate, a barista wants to send over the spending chart Claude made from her bank data, then delete the chat to tidy up.

She should know what travels with it. When a chat has used accounts linked through Personal Finance (beta; Pro, Max, and Ultra plans; US only), Claude asks before it publishes an artifact, such as an expense breakdown it built, from that chat. The artifact may include data from her bank accounts, and it stays until she deletes the artifact itself, even if she deletes the chat.

A shared chat link exposes the conversation too. It shows her messages and Claude's replies, including any figures from her accounts, and it can also show a chart or artifact that Claude made.